A clinic receptionist asks Claude to move an appointment on the Outlook calendar, and a prompt appears requesting her approval. She hesitates, worried that saying yes will let Claude rearrange the calendar whenever it likes from then on. With the Microsoft 365 connector, the **Allow once** option avoids that. She reads the request, selects **Allow once**, and only that single change is approved. Claude asks again next time. Other choices last longer: **Always allow** in the connector's **Tool permissions**, where it can be chosen, lets Claude use a tool without asking until **Needs approval** is selected again, and **Allow for all scheduled runs** lets later runs of a scheduled task use the tool unprompted.